**`OfContainers` or `OfString`: how to pick**

*Autocomplete shows me two variants on the `Container` field in the Anthropic Go SDK. I honestly don't know what separates them. Is one newer?*

The deciding question is whether the request uses Agent Skills. `Container` has the union type `anthropic.MessageCreateParamsContainerUnion`.

With skills, choose `OfContainers`. It loads the skills, and on a later request it also carries the container's `ID` next to the same `Skills`:

```go
Container: anthropic.MessageCreateParamsContainerUnion{
    OfContainers: &anthropic.ContainerParams{Skills: skills},
},
```

Without skills, choose `OfString`, which returns only a container id, for instance to keep files across requests or to continue after `pause_turn`:

```go
Container: anthropic.MessageCreateParamsContainerUnion{OfString: anthropic.String(id)},
```

Here `skills` is a `[]anthropic.SkillParams` and `id` comes from an earlier response. Both variants are non-beta.